Computer use, the Skills API, and the Files API became generally available on the Claude Platform with a note from Anthropic about migration: "Existing beta integrations keep working while you migrate." Developers who had built on the beta versions could therefore keep those integrations running during the move. Anthropic pointed developers to the documentation for computer use, the browser use tool, the Skills API, and the Files API to get started.